**Can I construct a Claude API beta name from the feature title and a date?**

*I've noticed betas look like `feature-name-YYYY-MM-DD`. I'd like a helper that builds the `anthropic-beta` value from a feature title and a date so I don't hardcode strings. Reasonable?*

Skip the helper and copy the documented name. The value in the `anthropic-beta` header, which turns on experimental Claude API features, has to be the exact beta name, and `feature-name-YYYY-MM-DD` is only the typical shape. The feature's title doesn't reliably give you the prefix either: the context editing beta is named `context-management-2025-06-27`. A constructed name that turns out to be invalid gets a `400` error response. Each feature's documentation states the exact string to send, so store that string as a constant and pass it unchanged:

```http
anthropic-beta: context-management-2025-06-27
```